**Tasklet: a timeline from Shortwave to launch**

Tasklet is a productivity startup whose cloud agents run on Claude. The dates and figures below follow Anthropic's customer case study of the company.

**2022.** The team starts building Shortwave, an AI-powered email client. One request keeps coming from its users: "Can the AI just run automatically?" They want the inbox to set off a HubSpot update, a Notion edit or a Slack message without their opening a chat window each time.

**Before June 2025.** While building that feature, the team sees that the idea reaches beyond email. An agent that can trigger on inbox events can also trigger on webhooks, schedules, RSS feeds and form submissions. An agent running unattended in the cloud has no need to live inside an email client.

**June 2025.** Work on Tasklet begins from scratch.

**By July 2025.** The first paying customers arrive.

**By October 2025.** Tasklet launches publicly.

**Five months after launch.** Revenue is growing 160% month over month, and annual recurring revenue (ARR) has passed $2.5M. Thousands of customer agents together execute 450,000 actions per day, counted as tool calls. Users create roughly 2,000 new agents daily.

**The outlook for 2026.** Andrew Lee, Tasklet's CEO, looked back on the launch year and offered a forecast for the next one. "2025 was the year of coding agents," he said. "We think 2026 will be the year of general purpose knowledge work agents."